**Deciding how plugins arrive on day one**

A training company's Owner, Fatima, is about to bring a dozen in-house plugins into Claude from a private github.com repository. She wants to settle how available they are to members at the moment they first show up, and not discover it afterward.

That choice is the **Default access** setting in organization plugin sync on claude.ai. When an Owner adds a github.com marketplace, which is a repository listing the organization's plugins, the **Sync from GitHub** dialog in **Organization settings** asks for **Default access**. The value chosen is the availability that the plugins in that marketplace start with.

Fatima opens **Plugins & skills**, selects **Add**, then **Sync from GitHub**, and picks the repository. She chooses the **Default access** just before selecting **Create**. Members see the plugins, with the availability set for them, under **Customize > Plugins**.